A developer whose Claude support chatbot keeps growing more complex may start sketching additional layers for the application. Evolving the architecture to match that complexity is a legitimate path. Before committing to it, the developer should consider options that demand less, and one of them is checking whether the chatbot is getting the most out of the prompts it already has. Optimizing those prompts is the work of prompt engineering.